**Artifact reads in Cowork and claude.ai cloud sessions**

Cowork and claude.ai cloud sessions changed in Claude Code 2.1.257 in how they handle artifacts that belong to someone other than the user. Reading such an artifact now always asks the user first. The rule holds even in auto mode, one of Claude Code's permission modes, so that mode does not skip the question.